**Windows paths for the Ruby MCP tutorial client**

A Windows server path passed to `client.rb`, the Ruby client in the Model Context Protocol (MCP) tutorial "Build an MCP client", should be written with forward slashes or with escaped backslashes. Either format works, so both of the following commands point the client at the same Ruby weather server script:

```bash
bundle exec ruby client.rb C:/projects/mcp-server/weather.rb
bundle exec ruby client.rb C:\\projects\\mcp-server\\weather.rb
```